Fifty-one days of solo work with Claude Code produced the Feature Factory, a self-learning development system described in a customer Q&A published by Anthropic. The company behind the story is Twilio, whose programmable APIs and tools add email, authentication, voice, video and text messaging to applications built by businesses and developers. The person who did the work had 11 years at Twilio and the title of Director of Product on its Programmable Voice team: Michael Carpenter.